**Has Claude read the PowerPoint instructions yet?**

Not at startup. When the `pptx` Agent Skill is available in the Claude API, Claude initially holds its name and description, which is enough to know that the Skill exists. The Skill's full instructions have not been loaded at that stage. This state, in which Claude discovers Skills from metadata alone, is the first level of what Agent Skills call progressive disclosure.